**Designing the retry loop for a plugin version switch**

A retry loop around a Claude Enterprise plugin rollback needs backoff, an attempt limit of your own, and a final read. Resending is harmless because the request is safe to repeat. The final read matters since the switch may have gone through despite a `5xx`. In the Python SDK:

```python
plugin = client.organization.plugins.retrieve("plugin_01Hq3vX8kZcN2mB7pR4tY9wL")
print(plugin.served_version_id)
```

Most `503` responses are temporary, such as an unavailable scan result. If one keeps returning, contact support or select a different version. These rules cover `POST /v1/organizations/plugins/{plugin_id}` in the Plugins API.